**What preflight check do people forget when tuning a multi-agent Claude app against an eval?**

Checking that the setting being tuned reaches every subagent. In a flow that spawns subagents, a parameter such as model, effort or prompt can silently fail to propagate. Each hill-climb round spent on that setting is then a no-op: you edit the value, re-run the eval, and the subagent works exactly as before. Two checks belong before the first round. Confirm that each subagent actually receives the parameters you plan to iterate on. Then confirm that your traces capture the subagents' turns as well as the parent agent's. Both checks apply to any parameter you intend to vary, for as many subagents as the flow creates.